A token that Noor's agent depends on has been reissued, and she needs to replace the stored one from her Rust maintenance job at a ticketing startup. She searches for a top-level accessor for stored logins directly under `client.beta()` and comes up empty.

In the Anthropic Rust SDK, Managed Agents credentials are nested under a vault, so the beta accessor is `client.beta().vaults().credentials()` and every path includes a vault ID. `create(CredentialCreateParams)` sends POST and `list(CredentialListParams)` sends GET to `/v1/vaults/{vault_id}/credentials`. `retrieve`, `update` and `delete` send GET, POST and DELETE to `/v1/vaults/{vault_id}/credentials/{credential_id}`, and `archive` sends POST to that path plus `/archive`.

```rust
// params: CredentialUpdateParams
client.beta().vaults().credentials().update(params).await
```

`create`, `retrieve`, `update` and `archive` return `BetaManagedAgentsCredential`. `list` returns `Page<BetaManagedAgentsCredential>`, and `delete` returns `BetaManagedAgentsDeletedCredential`.